# Worked example: printing replies and reporting failures with the Claude Agent SDK for Python

The task is a script that asks one question, prints Claude's text and explains any failure. It needs Python 3.10+ and `pip install claude-agent-sdk`.

```python
import anyio
from claude_agent_sdk import (
    query, ClaudeAgentOptions, AssistantMessage, TextBlock,
    CLINotFoundError, ResultError, ProcessError, CLIJSONDecodeError,
)

async def main():
    options = ClaudeAgentOptions(max_turns=1)
    try:
        async for message in query(prompt="Tell me a joke", options=options):
            if isinstance(message, AssistantMessage):
                for block in message.content:
                    if isinstance(block, TextBlock):
                        print(block.text)
    except CLINotFoundError:
        print("Please install Claude Code")
    except ResultError as e:
        print(f"Run failed: {e.subtype=} {e.terminal_reason=} {e.api_error_status=}")
        print(e.result or e.errors)
    except ProcessError as e:
        print(f"Process failed with exit code: {e.exit_code}")
    except CLIJSONDecodeError as e:
        print(f"Failed to parse response: {e}")

anyio.run(main)
```

**Types in play.** The script touches all three groups of main types. `ClaudeAgentOptions` is the configuration class. `AssistantMessage` is one of four message types, and the loop skips the other three: `UserMessage`, `SystemMessage` and `ResultMessage`. `TextBlock` is one of three content blocks, alongside `ToolUseBlock` and `ToolResultBlock`.

**When a run ends in an error result.** Suppose that the Claude Code CLI reports a terminal error result and exits. That result is yielded as the final `ResultMessage`, which this loop ignores, and `ResultError` is raised. No separate branch is needed in the loop, because the handler reads five fields from the exception: `subtype`, `terminal_reason`, `api_error_status`, `result` and `errors`.

**Handler order.** The `try` block wraps the whole `async for` loop. `CLINotFoundError` comes first, `ResultError` second, `ProcessError` third and `CLIJSONDecodeError` last. The middle pair can't be swapped: `ResultError` inherits from `ProcessError`, so placing the parent first would capture error results and print only an exit code.